**Positive and negative controls for the thinking-signature check**

An instrument that reads zero may be measuring nothing at all. The same holds when counting prefix breaks, which are edits to earlier conversation history that invalidate later `thinking` blocks on Claude models with preserved thinking (Claude Fable 5.2, Claude Mythos 5.2, Claude Fable 5.1, Claude Mythos 5.1, Opus 5.5+, Sonnet 5.5+ and Claude Haiku 5.5). A count deserves trust only after a conversation broken on purpose has been seen to register. The self-test in the Python probe `drop_block_probe.py` supplies that proof. It mints one thinking block and replays it twice under the `thinking-binding-controls-2026-08-01` beta.

*The negative control* sends the history back untouched as turn two. Nothing should be removed, so the response should carry:

```text
input_transformations: []
```

*The positive control* changes the first user message before replaying. The response should list exactly one `input_transformations` entry of the form `{"type": "thinking_dropped", ...}` with `reason: "prefix_binding_mismatch"`. On the Claude API the diagnosis header should also name `pattern=first_message_rewritten`.

Each control guards against a different error. A positive control with no drop means the check is not running for the request, and later zeros would say nothing about the harness. A negative control that does report a drop means the history changed although the probe edited nothing. Some component along the route, such as a proxy, an SDK middleware or a serializer, is rewriting it. In that case measurement stops and the component becomes the first finding of the investigation. Both responses are recorded either way.